**Q: I work in Claude Code most of the day. How do I get our team's components and styles over to Claude Design so the mockups match what we ship?**

Run this command from Claude Code:

```
/design-sync
```

It syncs your design system, meaning your styles, fonts, and components, with Claude Design. Once it's pulled in, what you build in Claude Design starts from the components you already have. Don't confuse it with `/design`, which is the Claude Code command for creating a design. One caution: the import reflects the quality of what it reads, so a messy codebase or an incomplete file will be visible in the resulting designs.